**Worked example: checking flows and queues before changing operating hours**

Suppose a developer wants to update a closure set in Zoom Contact Center and first see which flows and queues are listed for it. The calls below use the Zoom Contact Center API as inventoried in the Zoom plugin for Claude (Anthropic's knowledge-work-plugins repository), each under `https://api.zoom.us/v2`, with its operation ID alongside.

```
GET   /contact_center/closures                         listClosures
GET   /contact_center/closures/{closureSetId}          getAClosureSet
GET   /contact_center/closures/{closureSetId}/flows    listClosureSetFlows
GET   /contact_center/closures/{closureSetId}/queues   listClosureSetQueues
GET   /contact_center/flows/{flowId}                   getAFlow
PATCH /contact_center/closures/{closureSetId}          closureSetUpdate
```

The developer lists closures, opens one set, lists its flows and queues, inspects a flow and then patches the set. Replacing the set would instead mean POST to `/contact_center/closures` (`closuresSetCreate`) and DELETE on `/contact_center/closures/{closureSetId}` (`closureSetDelete`).

If a flow also needs work, PATCH on `/contact_center/flows/{flowId}` edits it (`EditFlow`) and DELETE deletes it (`DeleteFlow`). All flows are listed with GET on `/contact_center/flows` (`listFlows`), and POST there imports one (`ImportFlow`).

The same check works for business hours. The developer lists them with GET on `/contact_center/business_hours` (`listBusinessHours`) and reads one at `/contact_center/business_hours/{businessHourId}` (`getABusinessHour`). Adding `/flows` to that path gives `listBusinessHourFlows`, and adding `/queues` gives `listBusinessHourQueues`, both with GET. The change is made with PATCH (`businessHourUpdate`), removal with DELETE (`businessHourDelete`), and new business hours with POST on the collection path (`businessHourCreate`).